**Interleaved thinking**

Interleaved thinking is the Claude Platform term for thinking that happens during tool use. Thinking in general is the reasoning Claude does before it answers: testing approaches, checking results, and dropping paths that don't hold up. When Claude uses tools, it can also think after each tool result, and that ability is what interleaved thinking names.